**My Ruby worker and a teammate's C# service both need to list a Claude Managed Agents session's resources. Are we hitting different APIs? The method names don't look alike.**

You're both reaching one endpoint, `GET /v1/sessions/{session_id}/resources`. Only the capitalization of the SDK method differs:

| SDK languages | Method |
| --- | --- |
| Python, TypeScript, Ruby | `client.beta.sessions.resources.list()` |
| Go, C# | `client.Beta.Sessions.Resources.List()` |

Your Ruby worker uses the lowercase form, and the C# service uses the capitalized one. Either call lists the resources of the Claude Managed Agents session, such as mounted GitHub repositories, along with the ID of each. That ID is what you pass later to update a resource, for instance to rotate a repository's authorization token. The feature is in beta.